The founder of a marketplace for handmade ceramics wants two assistants: one to help buyers find pieces, and one to help sellers manage their listings. She is facing an empty folder and is unsure how to lay out the project around her existing services.

Claude for commerce, Anthropic's open-source blueprint, calls these a shopping agent and a merchant agent, and its Claude Code plugin has a command for starting either one:

```
/scaffold-commerce-agent
```

The command works in three steps. It interviews you about your stack, plays the plan back, and then scaffolds a shopping agent, a merchant agent, or both on the reference packages. Because the marketplace serves buyers and sellers, she has it scaffold both. The plugin uses the cloned repository from github.com/anthropics/commerce-agents as its reference, so she clones that first and installs the plugin according to the README.